The no-gap Docker Compose method for a Claude Enterprise MCP tunnel starts a second Compose project from the install's deployment directory before the first project is stopped. That second project gets a Docker network of its own. For this reason, one of the method's four conditions is that your MCP servers don't use the first project's Docker network. If they do use it, the method is ruled out, and the change has to go through the standard Docker Compose deploy, which has a gap in service.